# Decision guide: add a Claude Tag credential by API or in claude.ai?

A Claude Tag Bundle can hold credentials, which are secrets for outside services that Claude Tag attaches to the requests of sessions using the Bundle. The beta Create Bundle Credential endpoint (`POST /v1/organizations/claude_tag/bundles/{bundle_id}/credentials`) adds them programmatically, but some Bundles and credentials belong to claude.ai. The response shows which case applies.

| What comes back | What it says | Where to work |
|---|---|---|
| HTTP 200 with a `bundle_credential` object | The credential was stored | The API |
| HTTP 400, `bundle_on_call` | The Bundle is managed in claude.ai and can't be changed through the API | claude.ai |
| HTTP 400, `bundle_attachment_not_supported` | The Bundle has an attachment that the API does not support editing | claude.ai only |
| HTTP 409, `credential_host_in_use` | A read-only credential of the Bundle covers a host that `allowed_hosts` also covers | Narrow the hosts in the API, or change the existing credential in claude.ai |

The two 400 codes concern the Bundle as a whole. Rewriting the hosts, the `auth` block or the name will not help, since the request body is not what the API objects to.

The 409 is narrower. It concerns an overlap between the new credential and one existing credential, so a request whose `allowed_hosts` leaves out the shared host avoids that conflict. When the read-only credential itself has to change, a person makes the change in claude.ai, because the API can neither update nor delete it.

After a successful create, the returned object carries a `read_only` boolean, which is true when the API cannot update or delete that credential. It sits alongside `id`, `type`, `bundle_id`, `display_name`, `allowed_hosts`, `path_prefixes`, `auth`, `created_at`, `updated_at` and `last_used_at`.